A tabletop miniatures store generates product copy with a shell loop around the `ant` CLI on Amazon Bedrock. The owner points the loop at Claude Haiku 4.5 (`global.anthropic.claude-haiku-4-5-20251001-v1:0`), and a 400 error comes back although the credentials and region are unchanged.

The API version is the thing to check. By default `ant` sends `2026-10-21`. Claude models numbered 4.6 or lower, which include Claude Haiku 4.5, Claude Sonnet 4.6 and Claude Opus 4.6, don't support that version on Bedrock, and requests carrying it can return a 400 error.

To call these models, give `ant` a request body on stdin (standard input) in which `anthropic_version` is set to the Bedrock value:

```json
"anthropic_version": "bedrock-2023-05-31"
```

Keep `ANTHROPIC_BEDROCK_REGION` or `--bedrock-region` in place so that the latest `ant` still sends the request to `bedrock-runtime`.